**Splitting claude.ai costs by department**

To see each department's share of usage and cost, a Claude Enterprise organization needs to label its claude.ai projects and then report by label. Both steps became available in beta on December 10, 2026. Through the Admin API, its own systems could read the tag keys, extend a key's list of values, and apply tags to projects. The Usage and Cost Analytics API then offered breakdowns per project and per tag, for organizations with access to the labels. Those labels are project tags.